A maintainer preparing a pull request wants to see everything his branch changes, while earlier he only cared about what happened since he sat down. The `/diff` pane of Claude Code's `diff` mod compares the working tree against one of three bases.

The default is HEAD, split at the session's start. That start comes from `$.session.usage()`, so a resumed session keeps its first start and `/clear` begins anew. The second base is HEAD plainly. The third is the merge-base with the default branch, the commit where his branch diverged, which suits his review.

He presses `ctrl+x b` to move the base on. The base line under the header names any base other than the session's, and the choice is kept per repository in the plugin's store.